**Choosing a starting prompt for the Financial Analysis plugin**

Claude's Financial Analysis plugin is meant for building DCF (discounted cash flow) models, running comparable company analysis, structuring LBOs (leveraged buyouts), and reviewing financial models and pitch decks. Its Claude marketplace listing supplies four labeled example prompts, and each one matches a different kind of task.

**If the task is a discounted cash flow model,** the matching example is DCF Model. It pairs a company with a projection period: "Build a discounted cash flow model for Tesla with a 5-year projection".

**If the task is setting one company beside its peers,** look to Comps Analysis, where "comps" refers to comparable company analysis. The example names both the subject and the peer group: "Run a comparable company analysis for Stripe against public fintech peers".

**If the task is structuring a buyout,** LBO Model is the relevant example. It describes an unnamed company and gives a multiple of EBITDA (earnings before interest, taxes, depreciation and amortization): "Structure an LBO for a $2B enterprise software company at 6x EBITDA".

**If a pitch deck already exists and needs checking,** the Deck Review example applies. It lists three kinds of problems to look for: "Review this pitch deck for errors, inconsistencies, and missing data".

The first three prompts ask for a new model or analysis, while the fourth points at an existing document. Review of financial models is also among the plugin's stated uses, although the listing's review example concerns a pitch deck.